Comparing latency and token spend between `claude-sonnet-5-5` and `claude-opus-5-5` works best when requests to both models are recorded in the same way. Requests to either can be captured as traces, meaning full records of one request through a system, and viewed in the observability platform that the developer already has. No particular Claude model has to be chosen to get them. The Claude Platform feature that provides these traces is OpenTelemetry tracing, which is available on every model.